**When a Plugin's skill clashes with an organization skill**

A Claude Enterprise organization can have an organization skill that the Plugins API does not list. If a new Plugin headed for the organization's library marketplace contains a skill with that same name, the upload is refused with HTTP 409 and the clashing name appears in `details.skill_name`. There are two remedies: remove the organization skill in claude.ai, or give the Plugin's skill a different name. Create Plugin (`POST /v1/organizations/plugins`) reports this case with the `error_code` `skill_name_taken`.